SEP-2575 is the companion to SEP-2567, as described in SEP-2567, the Model Context Protocol (MCP) proposal created on 2026-03-11. SEP-2575 removes the `initialize` handshake. The protocol version and the optional capabilities that each side supports, which used to be established once per session and assumed for its duration, travel with each request instead. SEP-2567 makes the matching change of removing sessions and the `Mcp-Session-Id` header. The combined effect of the two proposals is that MCP is stateless at the protocol layer.